Out of habit from solo projects, Lena made three commits straight on her repository's default branch. Her new team wants a pull request, and when she asks Claude to open one, it refuses to push.

Claude Code's `/ship` command opens a pull request or merge request on GitHub, GitLab, Bitbucket, or Azure DevOps. It needs a branch that it can commit to and push, and it never pushes the default branch. That is why it printed `you're on the default branch, which /ship never pushes`.

Lena moves her commits to a new branch, for example by running this in her shell with a name of her choice:

```bash
git switch -c <branch>
```

Back at the Claude Code prompt, she runs `/ship` again with the same arguments as before.